**Decision guide: changing one issue or many in Canopy**

Canopy, the JIRA-like project management app specified in `prompts/canopy/BUILD_PLAN.md` of Anthropic's archived riv2025-long-horizon-coding-agent-demo repository, is planned with two editing routes. Quick actions handle a single issue in place, and bulk operations apply one change to a selection.

**For a single small edit, use a quick action.** A summary is edited inline: click it to edit, then click away to save. Status changes through a dropdown in the card or row. Clicking an avatar reassigns the issue, and the + button in a column header adds a new one.

**For the same change across several issues, use a bulk operation.** Issues are selected with checkboxes or Cmd+click, or all visible issues can be selected at once. A bulk update can set assignee, priority, labels, sprint or status. The summary is absent from that list, so summary edits go through inline editing. Bulk delete asks for confirmation first.

**To try out assignment as a team, use the multi-user simulation.** The plan lets a person create several users locally, switch between them, assign issues to different users and filter by assignee. It notes that all of these users share the same browser storage. A teammate's workload could be moved either one avatar click at a time or through one bulk assignee update.

**To confirm or reverse a change, watch the toasts.** Toasts are short on-screen notifications that report actions such as an issue being created or saved. Failures produce error toasts, and undo toasts stay actionable for a 5-second window. Notifications are local only, and the plan includes no external push notifications.